**Q: Files per demand letter in litigation-legal: which ones, and what's in each?**

A: The Litigation Counsel plugin (`litigation-legal`) in Anthropic's claude-for-legal repository gives each demand letter its own folder under `demand-letters/`, named with a slug (a short identifier for the letter):

```
demand-letters/
├── _README.md
└── [slug]/
    ├── intake.md
    ├── draft-v1.docx
    └── checklist.md
```

`intake.md` records context gathering, strategy, leverage and privilege filters. `draft-v1.docx` is the letter itself, joined by v2 and v3 as it is iterated. `checklist.md` is the post-send checklist, and it covers delivery, copies, calendared deadlines and follow-up.